**I clicked a shared Claude chat link that used to work and now it says the conversation isn't found. What happened?**

One known cause is that the person who created the chat has been removed from your Claude Team or Enterprise organization. After the chat's creator is removed, remaining members who try any of that user's shared chat URLs see this message:

"Conversation not found. The requested conversation either doesn't exist or you don't have permission to access it."

Removal ends the remaining members' access to the user's chats, including chat snapshots shared with the organization. If the author has recently left your organization in Claude, this message is the expected result.